`ZoomVideoSDKSessionContext` holds what the Zoom Video SDK for Windows needs to join a session: a `sessionName`, a `userName` and a JWT `token`. The Zoom plugin's Windows guide also turns off the audio connection at join time, so that audio is connected later in the `onSessionJoin` callback:

```cpp
ZoomVideoSDKSessionContext context;
context.sessionName = L"my-session";
context.userName = L"Bot";
context.token = L"your-jwt-token";
context.audioOption.connect = false;  // Connect audio in onSessionJoin
sdk->joinSession(context);
```